During code review at a real-estate listings company, a teammate flags a hand-rolled function that combines a list of hashes to check one access event against a signed root. The author admits he guessed the procedure from a blog post about hash trees, and nobody can say whether it is right.

The reference to check it against is RFC 9162 (https://www.rfc-editor.org/rfc/rfc9162). It defines the Merkle tree, inclusion proof and consistency proof algorithms used by the Access Transparency transparency log, a beta feature for eligible customers that is read through the Compliance API.

An inclusion proof must reproduce the signed root hash for the event that was served. A consistency proof shows that the current log still extends an earlier checkpoint, the signed commitment to all entries at that time. The team can implement both from RFC 9162 or run `axt-verify`, Anthropic's open-source verifier.